**Symptoms and causes: sending messages in the Claude Code VS Code chat panel**

Each entry pairs something you may notice in the chat panel of the Claude Code VS Code extension with the setting behind it.

*"Enter no longer sends my prompt."* `claudeCode.useCtrlEnterToSend` is probably on, which moves sending to Ctrl+Enter or Cmd+Enter. Restore its default, `false`, to send with Enter.

*"`Esc` dismisses menus but Claude keeps working."* That matches `claudeCode.escapeStopsClaude` being off (extension v2.1.330 or later, default `true`). In that state the **Stop** button ends a turn, while `Esc` continues to close menus and to decline permission requests and questions.

*"My message included a file path I never mentioned."* `claudeCode.attachOpenFile` adds the path of whichever file is open in the editor. It is on by default and exists from v2.1.271. Once off, the path travels only together with selected text.

*"My selection doesn't appear in the prompt box."* Look at `claudeCode.attachSelection` (v2.1.300 or later, default `true`), which adds selected editor text to messages and shows it there. If you prefer it off, bring the selection in as an @-mention.

*"A file is missing from @-mention suggestions, and selecting in it sends no text."* See whether it matches a `.gitignore` pattern. `claudeCode.respectGitIgnore`, on by default, keeps such files out of suggestions for workspace-relative paths and out of the chat panel's selection context. For selections, VS Code's `search.useIgnoreFiles` must be on too, and at most the file's path is added. The CLI in the integrated terminal is outside this filter and can receive the selected text.